Modal connections set up in the closed Claude Science desktop app don't come over to Claude. A new plugin for Modal is available in the Claude Directory, at claude.ai/directory/modal. Although the connection is not transferred, you keep your Modal account, your images, and your data.